A helper function that joins a feature label to a date in order to produce Claude API beta names is a poor design. Beta names only typically end up as `feature-name-YYYY-MM-DD`, and whenever the generated string is invalid the API responds with a `400` error. Copy the value unchanged from the feature's documentation into the `anthropic-beta` header or, in the Python SDK, into the `betas` parameter of `client.beta.messages.create`, for example `betas=["context-management-2025-06-27"]`. What the request must carry is the exact documented beta feature name.